Listings on a secondhand furniture marketplace need a category the moment a seller hits publish. The developer uses Claude Haiku 5.5 for most items and Claude Opus 5 for odd ones, and measured that even the lowest effort setting is too slow.

Both models can turn off thinking, the reasoning that comes before an answer, and both use the same Messages API value: `thinking.type` set to `"disabled"`. The condition is also shared, since it works only at `high` effort or lower.

```python
client = anthropic.Anthropic()

response = client.messages.create(
    model="claude-opus-5",
    max_tokens=1024,
    thinking={"type": "disabled"},
    messages=[{"role": "user", "content": "Category only: oak rocking chair"}],
)
```

In this Python call, swapping in `claude-haiku-5-5` needs no other edit. With `"disabled"`, neither model thinks at any point in the turn, and the response holds only text and tool calls. Quality drops on tasks with several steps.